**Q: My tools sit idle until the whole reply is finished. Can they start sooner, and is there a catch?**

They can. By default, the beta tool runner in the Anthropic TypeScript SDK, `anthropic.beta.messages.toolRunner()`, runs a reply's tools after your loop body for that reply ends. Set both `runToolsEagerly: true` and `stream: true`, and each tool starts as soon as the model finishes writing its call.

The catch is repeated execution. A tool that has started runs to the end, even if the reply is cut short or you replace the history. The model then never gets the result and may ask for the same call again. Defer calls that aren't safe to run twice with `runner.deferToolCall()`.